**Archiving versus deleting a memory store in the Claude API beta**

Archiving and deleting a memory store are two distinct calls in the Claude API beta. Deletion sends DELETE to the path that ends in `{memory_store_id}`. Archiving sends POST, with `/archive` added after that identifier.

```
DELETE /anthropic/v1/memory_stores/{memory_store_id}
POST /anthropic/v1/memory_stores/{memory_store_id}/archive
```

The second line is the endpoint that Anthropic's beta reference names Archive a Memory Store.